**Updating flowcharts in a Claude Project**

A new conversation in a dedicated Claude Project for process mapping is the way to update a flowchart when procedures change. This assumes that the process documents and flowchart standards have been uploaded to Project Knowledge. The user describes the updates, and Claude, which maintains context on the existing diagrams and the team's conventions, revises the specific sections while preserving consistency. The flowchart does not have to be started from scratch.